`execute_sql_with_feedback(sql)` is a Python helper in the Claude Cookbook's Text to SQL guide (September 23, 2024) that tries a query through the guide's `run_sql` function and reports the outcome as three values: a success flag, the result and a message. On failure the message is the exception text, which can then be fed back to Claude so that it can correct the SQL.

```python
def execute_sql_with_feedback(sql):
    try:
        result = run_sql(sql)
        return True, result, "Query executed successfully."
    except Exception as e:
        return False, None, str(e)
```